Async tools on the Claude Messages API have no beta header of their own. The feature lets an application answer a slow tool call immediately and deliver the result later, and it is set up in the request body: the wait tool is declared in `tools`, and the slow call is answered with a `tool_result` block whose `status` is `"running"`.